A photographer's assistant, Lena, wrote a server that lists a photo archive for an AI application. Images are easy to describe, since a PNG is `image/png`, but she has no ordinary type for folders. Her workaround is to add the word "FOLDER" to their names.

The Model Context Protocol (MCP) offers a cleaner way. In specification version 2026-07-28, servers MAY identify `file://` resources with an XDG MIME type to represent non-regular files, such as directories, that have no standard MIME type otherwise. The value for a directory is `inode/directory`, and it goes in the optional `mimeType` field of the resource definition, the object that describes one item a server shares:

```json
{
  "uri": "file:///archive/weddings",
  "name": "weddings",
  "mimeType": "inode/directory"
}
```

Using an XDG type is permitted rather than required, so Lena can adopt it for folders and drop the label from the names.